**Artifact or markdown file: two ways the doc-coauthoring skill holds a draft**

The doc-coauthoring skill, in Anthropic's anthropics/skills GitHub repository, gives Claude two sets of instructions for its drafting stage, "Refinement & Structure". Which set applies depends on whether Claude has access to artifacts.

| Moment | With artifact access | Without artifact access |
|---|---|---|
| Structure agreed | Use `create_file` to make an artifact and provide its link | Create a suitably named markdown file in the working directory, such as `decision-doc.md` or `technical-spec.md`, and confirm it |
| A section is drafted | Provide a link to the artifact | Confirm completion and name the file |
| An edit is made | Provide the artifact link after each edit | Just confirm that the edits are complete |

Much is the same on both paths. The first version of the document is a scaffold, meaning every section header with placeholder text beneath it. For the artifact, the skill suggests brief wording like "[To be written]" or "[Content here]".

Drafting means using `str_replace` to swap a section's placeholder for the real content. Claude then asks the user to read the draft and say what should change, and it notes that specific feedback helps it learn for the sections still to come.

Later revisions use `str_replace` too. The skill is firm that Claude should never reprint the whole document, and it has Claude keep iterating until the user is satisfied with that section.